The initiating-coverage skill's Task 5 reference, in Anthropic's anthropics/financial-services repository, sets word counts for key parts of the initiation report. Projection Assumptions must be 2,000-3,000 words with product-by-product and region-by-region detail. Scenario Analysis must be 1,500-2,000 words and give specific parameters for the Bull, Base and Bear cases. Management bios run 300-400 words each for 3-4 key executives. Thin assumptions and vague scenarios both appear on the reference's list of pitfalls to avoid.